Nobody on a bike-repair helpline team remembers touching the system prompt, yet a comparison of their Claude Haiku 5.5 requests says it differs between turns. The prompt is assembled from several templates, and they need the exact spot.

The difference matters because Claude Haiku 5.5 has preserved thinking: a `thinking` block's `signature` covers the `system` prompt it was produced under, and a re-rendered prompt loses the reasoning (`drop_block`) or fails the request (`error`). When `prefix_diff.py`, the preserved-thinking migration script, finds a mismatch between consecutive captured requests, it prints an attribution line giving the site and the first character that changed:

```text
system[0] changed at char 53: "... Be concise." -> "... Be concise. Current time: 2026-09-02T15:04:05Z."
```

The site is `system[0]`, the divergence begins at character 53, and the quoted text shows an appended clock value to search the templates for. Since these lines quote real conversation content, they should not be shared.